**Q: First time doing this. How do I point Claude Desktop on 3P at Microsoft Foundry and get the settings onto all our Macs and Windows PCs?**

Build the configuration once on an evaluation device, then export it:

1. Open the in-app configuration window from **Developer > Configure Third-Party Inference…**.
2. Under **Connection**, choose **Foundry** for **Inference provider**.
3. Complete the **Foundry credentials** card for your authentication approach.
4. Under **Models**, add one or more **Model list** entries, each using the Microsoft Foundry deployment name.
5. Click **Export**.

The export produces a `.mobileconfig` file for macOS or a `.reg` file for Windows. Deploy that file to your devices with MDM.